**The runner's proxy-authorization listener**

The listener is a forward proxy on `127.0.0.1` that the Claude Code self-hosted runner starts when `--proxy-authorization-command` or `--proxy-authorization-file` (v2.1.238 or later) is set. It comes up before the runner registers with the control plane, and the runner exits at startup if it can't start. Whichever of `HTTPS_PROXY` and `HTTP_PROXY` you set is rewritten to point at it. The listener then adds `Proxy-Authorization` to proxy traffic from the runner, its lifecycle hooks, and its sessions. The header value is never logged by the runner. Self-hosted environments are in public beta on Team and Enterprise plans.